**Q: If I dismiss a finding in pr-review-crew, does that cut the number of approvals my PR needs?**

No. A dismissal never lowers how many people must approve in the pull request review crew (`pr-review-crew` in anthropics/claude-quickstarts), and reviewers still see the finding.

The effects come in two stages. As soon as you post `/crew dismiss`, the workflow's dismiss job lists the finding in the crew's single comment, along with who dismissed it and why. From the crew's next run on that pull request, which is the next push or a retarget to a different base, the finding drops out of the fixes the crew offers and stops counting toward the exit code. It remains in the comment, marked as dismissed and by whom.